Where in the loop does the nudge go? The developer of an insurance-quote agent knows she wants Claude to check in after a silent stretch, but not the order of operations.

On the Claude API the nudge is a turn-scoped system message, which lasts until the next user message, and it follows the tool results. Requests include the betas `thinking-display-updates-2026-08-18` and `mid-conversation-system-clear-at-2026-08-21`. In this Python loop body, `results` holds the `tool_result` blocks, `spoke` is true when the step showed text, and `REMINDER` is the instruction string:

```python
QUIET_LIMIT = 5
MAX_REMINDERS = 3

messages.append({"role": "assistant", "content": response.content})
if response.stop_reason != "tool_use":
    break
messages.append({"role": "user", "content": results})

if spoke:
    quiet_steps = reminders = 0
else:
    quiet_steps += 1
if quiet_steps >= QUIET_LIMIT and reminders < MAX_REMINDERS:
    messages.append(
        {"role": "system", "content": REMINDER, "clear_at": "next_user_message"}
    )
    quiet_steps = 0
    reminders += 1
```

After each reminder the quiet count restarts at 0 and `reminders` rises by one.